While scoping a Windows app for design critiques, a project manager lists two must-haves: the view follows whoever is talking, and shared screens show up. She needs to know whether these come ready-made or add to the backlog.

That depends on who renders the video, says the comparison table in the Zoom Meeting SDK (Windows) skill of the partner-built Zoom plugin in anthropics/knowledge-work-plugins. In the SDK-rendered approach, where the SDK draws video into an `ICustomizedVideoContainer`, both are built in. Active speaker tracking comes through `VideoRenderElement_ACTIVE`, and screen share display comes through `ICustomizedShareRender`.

In the self-rendered approach, where the app draws raw frames from `IZoomSDKRenderer`, speaker tracking is manual and the screen share has to be displayed manually from raw data. Choosing self-rendering therefore adds two items to her backlog. The hybrid approach, which combines the two, is listed as a mix on both features.